**I assumed the whole 5.1 generation treats altered history the same way. True for Claude Fable 5.1 and Claude Mythos 5.1?**

No, version numbers don't predict it. Both are among the nine models with preserved thinking that run the prefix check, which fails when `system`, `tools`, or earlier messages changed after a thinking block was produced. With the beta setting `prefix_mismatch_behavior` unset, they fall into different groups:

- **400 error:** Claude Fable 5.2, Claude Mythos 5.2, Claude Mythos 5.1, Claude Opus 5.6, Claude Sonnet 5.6.
- **Possible 400 error** (rejected, or accepted without error): Claude Fable 5.1, Claude Opus 5.5, Claude Sonnet 5.5, Claude Haiku 5.5.

Message Batches API items are an exception. With the setting unset they get no error, and the API can drop the failing blocks.